Yesterday the grant-writing agent could open a nonprofit's Notion pages through MCP; today it can't. Its developer has been pasting in a fresh token by hand each time this happens.

Her Claude Managed Agents vault credential, of type `mcp_oauth`, holds only an access token. A credential without a `refresh` block works until the token expires, and then the agent loses access. Adding the block inside `auth` is what enables auto-refresh:

```json
"refresh": {
  "refresh_token": "<refresh token>",
  "client_id": "<your OAuth client_id>",
  "token_endpoint": "https://api.notion.com/v1/oauth/token",
  "token_endpoint_auth": { "type": "none" }
}
```

`token_endpoint` is the URL where Anthropic posts the `refresh_token` grant, renewing the token before it expires. When a developer has just an access token with no refresh capability, the right form is to omit `refresh` entirely and expect access to end at expiry.